**`original_content` and `content` in golden chunk matching**

`original_content` is the metadata field that the Python evaluation code in the Claude Cookbook contextual retrieval guide (September 13, 2024) reads first when it checks whether a retrieved result is a golden chunk, meaning a correct answer for the query. When that key is missing, the code falls back to `content`, and then to an empty string. Both sides are stripped of surrounding whitespace, and only an exact string match counts.

```python
retrieved_content = (
    doc["metadata"]
    .get("original_content", doc["metadata"].get("content", ""))
    .strip()
)
if retrieved_content == golden_content:
    chunks_found += 1
    break
```